**How do I keep an integration from breaking when a third-party API changes its version or response format?**

Anthropic's guide "How to integrate APIs seamlessly" (October 27, 2025) recommends three measures. First, implement versioned clients that support multiple API versions simultaneously. Second, use schema validation to catch breaking changes early. Third, create adapter layers, which are code that translates between the old and new response formats. The guide describes the underlying problem as schema changes in third-party APIs that break production integrations without warning. It also lists "Generate contract tests for schema validation" as a prompt for asking Claude to generate tests once an integration is implemented.